A reviewer of the Anthropic SDK for TypeScript may raise an absent check in two situations only. In one, the value settles a security or permission question. In the other, code reads into an error body that might not be an object and would otherwise throw; the fields read there still pass through as-is. Beyond those, REVIEW.md in anthropic-sdk-typescript says to stay silent about unchecked API responses, absent client-side validation, and missing runtime type checks on input that the caller's types cover, and not to propose them for robustness or idiom.